Go code that sees `""`, Ruby code that sees `nil`, and Java code that sees `Optional.empty()` have learned the same thing about a Claude Managed Agents (beta) thread: no workflow run (an executing program that the agent wrote) created it. Python and Rust show `None`, and raw JSON shows `null`. A run's own threads carry the run's ID instead, as do their `session.thread_created` events. The field is `workflow_run_id`, spelled `workflowRunId` in Java, `workflowRunID` in PHP, and `WorkflowRunID` in C# and Go.